**We'd rather not create another Google Cloud project. Our existing one is already linked and carries traffic from ineligible customers. Any alternative?**

There is one, provided you haven't yet accepted the Platform Zero Data Retention terms. On Claude Models on Google Cloud (Google managed), you can ask your Anthropic account team to keep zero data retention (ZDR) off a linked project that those requests already use. The tradeoff is that the exclusion applies to the entire project, so all of it has to meet the 30-day data retention requirement of the models it uses. Hold off on accepting the terms until the account team has confirmed that ZDR will stay off that project.